**Q: I'm looking through Anthropic's anthropics/commerce-agents repo on GitHub. Am I right that `examples/retail` is the baseline demo, the one the other tooling falls back on?**

Yes, in the sense that the SDK consoles and the reference MCP servers load the retail backend by default. The example lives in `examples/retail` and models a made-up store called ACME. It runs both of the repository's agents, the shopper-facing storefront agent and the merchant portal agent, over one catalog, and it does so with the built-in components only. If you start an SDK console or a reference MCP server from the repository and leave its default in place, the retail example's backend is the one you are working against.